A film location agency has a mixed pile of material for getting Claude to complete PDF shoot applications: general instructions, a form guide, a method list, worked examples and three Python programs. The developer wants one tidy home for all of it without Claude reading everything each time.

A single Agent Skill directory can combine instructions, reference files and scripts. Anthropic's `pdf/` example is laid out like this:

```text
pdf/
  SKILL.md
  FORMS.md
  reference.md
  examples.md
  scripts/
    analyze_form.py
    fill_form.py
    validate.py
```

`SKILL.md` holds the main instructions and loads when the Skill is triggered. `FORMS.md` (form-filling guide), `reference.md` (API reference) and `examples.md` (usage examples) load as needed. Inside `scripts/`, `analyze_form.py` is a utility script that is run, not loaded, `fill_form.py` fills forms, and `validate.py` handles validation. The agency's files map onto this layout one for one.